A freelance game developer opened a fresh AWS account last week and has never called a Claude model from it. She plans to use Claude Code through Amazon Bedrock tonight and worries that an approval process will keep her waiting for days.

One step is required before an Anthropic model is invoked for the first time: submitting use case details. It is done once per AWS account. The procedure is:

1. Make sure that your identity has the right IAM permissions.
2. Go to the Amazon Bedrock console at https://console.aws.amazon.com/bedrock/.
3. Open the **Model catalog** and select an Anthropic model.
4. Complete the use case form.

Access is granted as soon as the form is submitted, so she can continue with the Claude Code setup the same evening. Both the login wizard and the manual setup through environment variables depend on this AWS-side step.